**Q: My cron job's log will be useless if the agent dumps a huge reply into it. How should I consume messages from `query()` in the Python Claude Agent SDK?**

The Claude Cookbook recipe "Build a scheduled repository reviewer" (published August 26, 2026) handles this in its `run_review` runner. It streams messages from `query()` and pattern-matches each one. For an `AssistantMessage`, every non-empty `TextBlock` is printed through `clip`, the recipe's length-capping helper, so one long reply cannot flood a scheduled log. Each `ToolUseBlock` adds its `name` to a list of attempted tools.

```python
async for message in query(prompt=prompt, options=options):
    match message:
        case AssistantMessage(content=blocks):
            for block in blocks:
                match block:
                    case TextBlock(text=text):
                        line = text.strip()
                        if line:
                            print(f"[{label}] {clip(line)}")
                    case ToolUseBlock(name=tool_name):
                        outcome.tools_attempted.append(tool_name)
```

A line that gets cut carries a visible marker.